Will a whole season of screenplay drafts fit in one request? A writers' room tool shows a "fits / too long" badge, and its developer set the threshold at 750,000 words from memory. The tool calls Claude Fable 5.1, whose context window is 1M tokens.

That threshold belongs to older models. On the current tokenizer, introduced with Claude Opus 4.7, 1M tokens is roughly 555k words or 2.5M Unicode characters. Models before that tokenizer fit about 750k words in 1M tokens. For a smaller window, 200k tokens is roughly 150k words.

The badge for Claude Fable 5.1 should compare against about 555,000 words or 2.5 million characters. A 480,000-word season passes that check, and a 620,000-word season fails it, though the old threshold would have let it through. These conversions are rough guides, so drafts near the line deserve some margin.